An organization with a legacy zero data retention (Legacy ZDR) arrangement can be refused when it calls certain Claude models. Some models require 30-day data retention, and a call to one that falls outside the arrangement fails with the text below:

```text
In order to access this model, your organization or workspace must have data retention enabled.
```

Except for Claude Mythos models, which give a 404, the Claude API sends this data retention error as HTTP 400, type `invalid_request_error`.